Priyanka writes onboarding notes for a data team where some people use PowerShell, others Command Prompt, and others a different shell entirely. She has started drafting three versions of the step that connects Claude Code to an outside tool.

One version is enough. In Claude Code, `claude mcp add` registers an MCP server, a source of extra tools over the Model Context Protocol, and it works the same in every shell, including PowerShell and Command Prompt. It is run in the terminal rather than inside a `claude` session:

```bash
claude mcp add --transport http claude-code-docs https://code.claude.com/docs/mcp
```

Her notes should also explain the in-session counterpart. Once someone has started `claude`, typing `/mcp` lets them check and manage the servers they have already added.